**First managed settings on a machine: keep Claude Desktop's policies in force**

Dev runs IT for a twelve-person agency. His designers' and developers' computers have never had an administrator-controlled Claude Code configuration. He is about to install the first one, containing only rules that stop Claude from using the desktop app's extra tools, and he doesn't want it to push aside the controls the app already enforces.

Claude Desktop passes policies to Claude Code when it runs Code tab sessions. On a machine with no managed settings yet, a file of deny rules for Desktop's own MCP servers (entries such as `mcp__computer-use` under `permissions.deny`) should come with one more key: set `parentSettingsBehavior` to `"merge"`. With that value, Claude Code keeps applying the policies that Claude Desktop passes to it, alongside Dev's new deny rules.